A backend developer is building an internal dashboard that pulls website figures programmatically. He is unsure whether the fields he wants can be requested together, how to handle long result sets, and whether his requests will stay within usage limits.

The Claude marketplace plugin Google Analytics Skills – Automations.app has a skill for these questions: `ga4-data-api-report-planning`. It drafts read-only report requests for the Google Analytics Data API. It also validates four things: dimension/metric compatibility, aggregation, pagination and quota. Compatibility addresses his question about combining fields, pagination his long results, and quota his limits.

The skill has two intended uses, API query specs and response QA. He can apply it while specifying a request and again when checking the response that comes back.